The `strictKnownMarketplaces` allow list and `blockedMarketplaces` block list are checked whenever someone adds a plugin marketplace from a Git repository in Claude, Claude Desktop or Cowork. The check covers marketplaces users add for themselves in Customize and those added organization-wide in Organization settings > Plugins & skills. Claude refuses any repository the lists don't permit, except Anthropic-built marketplaces. Set the lists in Organization settings; a `managed-settings.json` file or MDM policy deployed to computers applies only to Claude Code on those computers.